**Check where you are before checking who you are**

A freelance developer is finishing an appointment-reminder bot for a dental group and needs to connect the client's AWS account. Anthropic's Verification Portal stops him with "Admin access needed". He assumes that his permissions are too low and begins asking around for more.

The organization comes first. He should confirm that he is signed in to the organization that he wants to link from. If he isn't, he opens the portal in the right organization.

His role matters only once the organization is correct, and there are two outcomes:

- He holds a role that can link accounts, so he clicks **Try again**.
- He doesn't hold such a role, so he asks someone who does to link the account.